**Q: I turned on "Allow API keys to perform sensitive actions" in Claude Console. I assumed my Console Admin API key could now do everything, but some requests are still off limits. Why?**

A Console Admin API key doesn't belong to a user or a service account, and for that reason some sensitive actions (Admin API requests that change access, weaken protections, or move data) stay closed to it even with the setting on. It can't:

* Set a workspace's External Storage or human review
* Add, change, or delete an OpenTelemetry destination, or change the workspaces it covers
* Send the `data_controls` requests

Use an access token for those. When a tool accepts only an API key, give it a personal key or service account key scoped to the organization.